**Q: Is there any way to run Claude Code sessions on our own servers?**

Yes. On August 6, 2026, Anthropic announced that self-hosted environments for Claude Code were in public beta. A self-hosted environment lets an organization run Claude Code sessions on its own infrastructure rather than on Anthropic-hosted infrastructure. The feature was offered to organizations on Claude Team and Enterprise plans, is off by default, and is not available for organizations using ZDR. Self-hosting moves where the session executes, but the conversation itself, meaning prompts, responses and tool results, is still sent to Anthropic for inference.